**I've got a bunch of Python functions decorated with `@function_tool` from the OpenAI Agents SDK. What do I use in the Claude Agent SDK, and will I be rewriting all of them?**

The equivalent has two parts: the `@tool` decorator, which defines each tool, and `create_sdk_mcp_server`, which bundles tools so the agent can use them. Both come from the Python package:

```python
from claude_agent_sdk import create_sdk_mcp_server, tool
```

You won't be rewriting your business logic. The logic inside each function stays the same, and only the wrapper changes. If your expense tool looks up a category's limit in a dict such as `{"meals": 75.0, "travel": 500.0}`, that lookup carries over as it is, while the decorator, the signature and the return format are adapted to the Claude Agent SDK.